The `testdino-audit` skill sets an order of preference among the audit tools of the TestDino MCP server. The current tools are a split pair, `get_audit_report` and `submit_audit_report`, and the skill tells Claude to prefer them when they are available. The legacy tool is `test_audit`, which takes an `action` parameter; Claude is to use it when it is the only audit tool exposed. A final rule states: "Do not invent a tool that is not in the available tool list."